A chess-coaching app holds its lessons on `claude-mythos-5-2`, but a separate background worker with its own model setting shrinks long chats. One run used a model without preserved thinking. The developer fixed the setting before the next run, yet an analysis reply kept through both runs still fails.

With compaction on the Claude API (beta, header `compact-2026-09-04`), thinking blocks in kept turns, the turns that follow the summary block, stay valid only if the compaction request ran on a model with preserved thinking, meaning one that checks earlier thinking against its original conversation. The rule covers every compaction request since the thinking block was produced, so a correct latest run doesn't undo the earlier one.

One way to meet the condition is to drop the worker's separate setting and send every compaction request to the conversation's own model, here `claude-mythos-5-2`.